A chess-and-puzzle tutor is tuned with care: its requests set a thinking type and an effort level chosen after weeks of testing. Some replies, the ones written by a stand-in model after the first declined, read differently, though every call succeeded.

Server-side fallback is the beta Messages API feature at work here; it retries refused requests on another model when `fallbacks` and the `server-side-fallback-2026-07-01` beta are sent. A fallback model may lack the effort level, thinking type or fast mode that the request asked for. In that case it uses its own default, and the API raises no error.

Since nothing fails, the tutor has to look for the handover itself. A `fallback_message` entry in `usage.iterations` means that a fallback model ran, and the response's `model` names the model that answered. Logging both lets the developer review those replies, and naming tested models in `fallbacks` controls which ones take over.